**Four keys documented in Claude Desktop v4.23118.0**

`disableDesktopLocalSessions`, `sshConfigs`, `disableWslSessions` and `claudeCodeProcessWrapperEnabled` entered the Claude Desktop configuration reference in v4.23118.0 (2026-11-05), although earlier versions already read all four.

- `disableDesktopLocalSessions` (`boolean`) disables local Code sessions.
- `sshConfigs` (Beta, `object[]`) defines SSH connections.
- `disableWslSessions` (`boolean`) blocks WSL (Windows Subsystem for Linux) sessions and is read from an MDM (device management) profile only.
- `claudeCodeProcessWrapperEnabled` (`boolean`) uses Claude Code's corporate launcher.

Their places in JSON:

```json
{
  "codeSurface": {
    "disableDesktopLocalSessions": "<boolean>",
    "sshConfigs": [
      {
        "id": "<string>",
        "name": "<string>",
        "sshHost": "<string>",
        "sshPort": "<integer>",
        "sshIdentityFile": "<string>"
      }
    ]
  },
  "workspace": {
    "disableWslSessions": "<boolean>",
    "claudeCodeProcessWrapperEnabled": "<boolean>"
  }
}
```